**Q: Can you walk me through the openshell-policy design from first draft to production?**

The openshell-policy reference in anthropics/claude-quickstarts has six steps:

1. A person signs `ceiling.yaml`, the most access a kind of agent may hold, with `agentpolicy ceiling sign`. Claude may draft it; signing stays human.
2. Agents start minimal with `base.yaml` plus an empty `policy.yaml`, and denials are captured.
3. `grow` proves each candidate policy against base + ceiling before anything else.
4. A Claude reviewer (`review.mode: claude`) approves, narrows or rejects.
5. `shrink` revokes unused grants and `promote` seeds the next run with accepted changes. Each is proved, and each is a diff a person merges.
6. The result is frozen for production with `proposals: false`, `check` in CI and the dispatcher's proofs.